**Finding a Plugin's latest version in the version list**

To pick out a Plugin's latest version from its version list, read the very first entry of the `data` array on page one. The List Plugin Versions endpoint of Anthropic's Plugins API sorts newest first, and that opening entry is the same version the Plugin's `latest_version_id` points to. The endpoint's path is `/v1/organizations/plugins/{plugin_id}/versions`, and only Claude Enterprise organizations without HIPAA readiness enabled can call it.